Programs that share a group row in the Main rivals table have their cited figures recorded elsewhere in the competitive map built by Anthropic's asset-comps skill (anthropics/life-sciences repository). They go in the Pipeline table, which lists drug and company, mechanism, stage, key data and timeline with the latest stage on top; other programs covered earlier in the map show just name and stage there. For drugs that were pulled or failed, the map records drug and company, what happened and why, and what the drug under study can learn from it, in one table headed Withdrawn/Failed.